Two short phrases outweighed every other measured cost-adding pattern in Claude prompts, together costing about double the rest combined. The 48% per-case increase came from repeated lookups and renewed deliberation, and its cause was "verify twice". The 39% increase came from tool calls the task did not need, and its cause was "be maximally thorough". Your own app's figures may differ, so measure them again. Phrases like these belong to the category of action-triggering instructions.